Keeping a running tunnel both observed and current takes two habits on Claude Platform, where MCP tunnels are in research preview. The first is log monitoring: alert whenever the tunnel stack produces errors, warnings or unusual traffic patterns. The second is image maintenance: follow new releases of the proxy as they appear, and pin each image by its SHA-256 digest.